**Q: I assumed resuming in Claude Code always keeps the old session ID. I want to pick up an old conversation but have it count as a new session. Is that impossible?**

It's possible. Reusing the original ID is what happens on a plain resume, but the Claude Code CLI flag `--fork-session` changes that: the resumed conversation gets a newly created session ID. The flag is meant to be paired with one of the two resume flags, `--resume` or `--continue`.

```bash
claude --resume abc123 --fork-session
```

That command resumes session `abc123` under a fresh ID. To do the same with the most recent conversation in the current directory, combine `--continue` with `--fork-session`.